**Spotting a trend is one thing. What does the IRC's Burkina Faso health team actually do with the multi-month view in its Claude-built dashboard?**

It plans ahead. Anthropic's case study on the International Rescue Committee (IRC) says the team can now anticipate surges and plan staffing, supplies and outreach accordingly. That ability comes from multi-month trend analysis, meaning the review of health data across several months instead of one month at a time. The case study's example is February 2026, when the analysis caught an early respiratory infection spike of more than 25,000 pneumonia cases in one month. That finding informed staffing and supply planning. The dashboard itself is an offline HTML file built with Claude Enterprise.